A community radio station is building two clients for its show-prep agent on Claude Managed Agents: a plain C# desktop window and a scrolling studio sign that tracks text in its own structures. Both should show replies as they are generated.

Event deltas (beta) can be accumulated in two ways, and each client suits one. Every SDK that supports event deltas includes an accumulator helper that does the `index` bookkeeping (`Index` in C# and Go), meaning it tracks which content block each fragment extends. The desktop window can rely on that.

The sign calls for the manual pattern, which works in every language and fits custom bookkeeping. Applied to the SDK's generated event types, it holds preview text in a temporary map keyed by `(event_id, index)`, treats the buffered `agent.message` as the record, and reconciles the two for each model request.